# Code review: a status poller for Claude Code background sessions

**Change under review.** A teammate added a shell script meant to record the state of Claude Code background sessions, which are conversations that run with no terminal attached, and to serve as the basis for alerts.

```bash
while true; do
  ls ~/.claude/jobs/ > status.txt
  sleep 30
done
```

**Comment 1: wrong interface.** The files under `~/.claude/jobs/` are not what a script should read for session state. Any script or program that needs that state should call `claude agents --json`:

```bash
while true; do
  claude agents --json > status.json
  sleep 30
done
```

**Comment 2: alerts may not need polling.** While agent view, the session list opened with `claude agents`, is open, Claude Code already notifies you in three cases: a local background session starts needing your input, it finishes, or it fails. Delivery goes through your configured terminal notification channel, chosen by `preferredNotifChannel`. That is the same setting the rest of Claude Code uses for notifications.

**Comment 3: a hook exists for custom handling.** These notifications also fire the `Notification` hook. The type is `agent_needs_input` or `agent_completed`, so custom alert logic can distinguish on those two values.

**Comment 4: two limits on the built-in route.** First, the notifications described above depend on agent view being open. Second, sessions that run on a schedule, such as `/loop` sessions, notify only when they need your input, so they send no finish or failure notification.

**Verdict.** Changes requested. Replace the directory listing with `claude agents --json`, and move the alerting to the `Notification` hook if those two limits are acceptable. Agent view is in research preview, and its interface may change.